Fatima, a QA engineer, has a habit during long debugging conversations with Claude Code in VS Code: she clicks the context indicator to compact the conversation. On her new laptop, she clicks it and the conversation isn't compacted, so she suspects a bug.

The number of clicks depends on the **New Look** setting (`claudeCode.newLook`) of the Claude Code VS Code extension, which changes the design of the chat panel and the sessions list.

- With New Look off, clicking the context indicator compacts the conversation.
- With New Look on, she clicks the indicator and then clicks **Compact**.

Her new laptop has New Look on, so the second click was missing. To confirm the design in any window, Fatima can type `/` in the prompt box. A **Turn off new look** entry means that New Look is on there.